`notifications/tasks/created` tells a requestor that its task exists and polling can begin, according to the Model Context Protocol (MCP) proposal SEP-1686 (created 2025-10-20). The receiver, the party handling the task-augmented request, MUST send it when it creates a task. The task ID travels in the `modelcontextprotocol.io/related-task` metadata key, and the parameters contain nothing else:

```json
{
  "jsonrpc": "2.0",
  "method": "notifications/tasks/created",
  "params": {
    "_meta": {
      "modelcontextprotocol.io/related-task": {
        "taskId": "786512e2-9e0d-44bd-8f29-789f320fe840"
      }
    }
  }
}
```

SEP-1686 is kept as a historical record of the experimental tasks feature in the `2025-11-25` specification.